Planning a migration, such as a move from the legacy Claude Fable 5 to the current Claude Fable 5.2, raises two questions: where a model stands in its lifecycle, and what has been committed about its retirement. Claude Platform answers both for every Claude model, not only the Fable models. The answers are collected on the documentation page named "Model deprecations".